Twenty-four tools, spread over scenarios, connections, data stores, data store records and teams, make up the tool list of a plugin in the Claude marketplace that builds automations and AI Agents from Claude. Scenarios get the largest share with ten tools, while connections and teams have two apiece. The plugin with this list is Make.